**Authenticating agents with AWS, Google Cloud or Azure credentials**

Teams can authenticate an agent through a cloud provider, because the Claude Agent SDK accepts third-party API providers. For Microsoft Foundry, configure Azure credentials and set `CLAUDE_CODE_USE_FOUNDRY=1`. For Google Cloud's Agent Platform, configure Google Cloud credentials and set `CLAUDE_CODE_USE_VERTEX=1`. For Amazon Bedrock, configure AWS credentials and set `CLAUDE_CODE_USE_BEDROCK=1`. On macOS or Linux, the Bedrock variable is exported like this:

```bash
export CLAUDE_CODE_USE_BEDROCK=1
```